Solo house style, as defined in the `/cold-start-interview` skill of Anthropic's claude-for-legal litigation-legal plugin, covers four topics. They are client updates (format, tone and cadence), the retainer or engagement agreement template, privilege conventions (marking and review mechanic), and legal hold. The skill includes legal hold because preservation matters even for a solo when litigation is anticipated. For solo users, Claude is told to skip the board-memo, reserve-memo and outside-counsel-directive questions entirely.